**Self-check quiz: predict what the API does**

Each scenario uses async tools on the Claude Messages API. A running result reports on a call still in progress, a late result is delivered afterwards, and the wait tool is what Claude calls to wait.

**1.** All async calls ended an hour ago, and one late result remains in `messages`. You set `compaction`. What comes back?
*A 400 error. The parameter is rejected while any running or late result is in `messages`, whether or not the calls have ended.*

**2.** You submit a request containing `status` as part of a batch.
*Its result is `errored`. A batched request with the wait tool meets the same end.*

**3.** Preserved thinking is in effect and you append a late result. Does the prefix check fail?
*No. Running and late results are new content at the conversation's end, so they pass. The prompt cache usually survives as well, since the late result lands after what was cached.*

**4.** `clear_tool_uses_20250919` is active and an async call has finished. Are its results cleared?
*They stay, along with the call. They can keep the prompt above an `input_tokens` trigger, the default, so every new ordinary result may push out an older one and invalidate the cache. `clear_at_least` reduces this by clearing larger batches.*

**5.** A request declares the wait tool and the advisor tool, but has no running or late results yet. The advisor's `model` lacks async tool support.
*The request returns a 400 error. Any one of the wait tool, a running result or a late result is enough to require an advisor model that supports async tools.*